**Mods API methods as events in Claude Code**

The mods API is the set of `$` methods that a Claude Code mod, a plugin with a hooks module, can call. Most of these methods double as events, and each event takes its name from the method's namespace and method name: `fs.read`, `model.complete` and `ui.open` are examples. When the event appears in the `OpEventOf` type in the type declarations for your Claude Code build, a hook on it has three possible returns:

```js
next(e)
{ deny: reason }
{ value }
```